# Code review: adding policy attestations to a user profile sync job (Anthropic PHP SDK)

The pull request upgrades a sync job to `anthropic-sdk-php` 1.18.0 (2026-12-07) and defines the beta values the job passes to its calls:

```php
// The application's own lists of beta values
$attestationWriteBetas = [];
$eligibilityListBetas  = ['platform-efs-attestation-2026-11-05'];
```

**Comment 1, blocking.** These lists are backwards. From 1.18.0 the beta user profiles resource sent no beta value by default, so nothing enables `policy_attestations` unless the job passes `platform-efs-attestation-2026-11-05` itself, for reads as well as writes. The eligibility list methods (list, retrieve, download) attach that value automatically. Suggested fix:

```php
$attestationWriteBetas = ['platform-efs-attestation-2026-11-05'];
$eligibilityListBetas  = [];
```

**Comment 2.** To withdraw an attestation, send null for it. Any other value must be an object.

**Comment 3.** The job can use more of this release. The beta resource matched the generally available fields plus `policy_attestations`, kept its enrollment URL method, and gained `programs`, `enforcement_status`, `enforcement_actions` and an enforcement status filter for listing.

**Comment 4.** For workspace lookups, 1.18.0 added a `user_profile_ids` filter to list workspaces and the `storage_capacity_reached` error code on workspaces. It also added typed errors for the eligibility list methods and `plugin_id` in organization skills analytics, and the client stopped running autoloaders on built-in type names.

**Comment 5, informational.** Google-managed data controls for user profiles and for Google Cloud projects arrived earlier, in 1.14.0 (2026-11-24), along with support for compliance review cases, notices and items. The 1.18.0 upgrade already includes them.